# Design note: the tool layer of an MCP host

**Context.** We are building a host, the Model Context Protocol (MCP) term for an AI application that manages MCP clients, with one client per server. The target protocol version is `2026-07-28`. This note covers how tools reach the language model, how long tool lists are kept, and what comes back from tool calls.

**One registry.** The host fetches the available tools from each connected server and merges them into a single registry that the model can access. From it, the model learns which actions it can perform and produces the matching tool calls during a conversation. In pseudo-code that follows MCP Python SDK patterns, with `app` and `conversation` standing for our own objects:

```python
available_tools = []
for client in app.mcp_clients():
    tools_response = await client.list_tools()
    available_tools.extend(tools_response.tools)
conversation.register_available_tools(available_tools)
```

**Caching.** Tool lists come from the `tools/list` request, whose result is marked `"resultType": "complete"` and includes two caching fields.

- `ttlMs` is a hint about freshness, and its unit is milliseconds. A value of `300000` allows the list to be cached for five minutes.
- `cacheScope` indicates who is allowed to reuse the response.

These two summaries are not the whole contract. Our implementation follows the caching utility in the MCP specification, which defines the full rules.

**Content handling.** Tools run through `tools/call`, and each content object in the result has a `type` of `text`, `image`, `audio`, `resource_link` (a resource link) or `resource` (an embedded resource). Since some models do not accept every one of these types, our clients may need to handle content that the chosen model does not support.